# Design Note: Parallel Work and Prompt Caching on the Claude API

**Problem.** A pipeline asks several questions about one large shared context. Prompt caching should let most requests read the shared prefix from cache, where a prefix is the leading part of the prompt up to a `cache_control` breakpoint. Launching everything at once defeats that goal.

**Constraint.** The Claude API makes a cache entry readable only after the first response begins streaming. Requests sent simultaneously cannot read what their siblings are still writing. Ten parallel requests with identical prefixes are ten full-price requests.

**Fan-out with identical prefixes.** Stagger the launch in three steps:

1. Send a single request.
2. Wait for its first streamed token. Waiting for the complete response is unnecessary.
3. Send the remaining N-1 requests, which read the entry that the first request wrote.

**Multi-agent designs.** The same arithmetic applies to agent workers, with an added hazard. Caching is a prefix match on exact bytes. If N parallel workers each build a slightly different prompt over the same context, they write N separate cache entries, and no worker reads another's entry.

Where input cost dominates the bill, two arrangements convert those writes into reads:

| Arrangement | Effect on the cache |
|---|---|
| Fewer lanes over a byte-identical shared prefix | Lanes read a common entry |
| One worker making N sequential passes | Later passes read what was written earlier |

A byte-identical prefix alone is not sufficient for parallel lanes. They also need the staggered launch, since the shared entry is unreadable until the first response starts to stream.